**`additionalDirectories` and `add_dirs` in the Agent SDK**

The Agent SDK's `additionalDirectories` option in TypeScript and `add_dirs` option in Python give Claude access to extra directories. The SDK hands each entry to Claude Code as `--add-dir`, so these directories behave like ones added with that flag. They receive the same exceptions under which Claude Code loads a few configuration types, such as skills, commands and subagents, from an added directory. The TypeScript option has the same name as the `permissions.additionalDirectories` settings key, but it follows the flag's behavior.